Confirming which defaults a new Claude Tag host rule received needs no second call, since creation returns the full domain entry. For an allow rule given only hosts, its `match` looks like this:

```json
"match": {
  "hosts": ["status.example.com"],
  "ports": [443],
  "methods": ["GET", "HEAD", "OPTIONS"],
  "path_patterns": null,
  "condition": null
}
```

Beside it are an `id` starting with `apr_`, `bundle_id`, `action` (here `{ "type": "allow" }`), `read_only`, `created_at`, and `updated_at`. The object's `type` is `bundle_domain`. The Claude Tag API is in beta and restricted to Claude Enterprise organizations.